**`Enter` and `Esc` during a Claude Code tool call**

`Enter` and `Esc` affect `PostToolUse` hooks differently in Claude Code. These hooks are the handlers that run after a tool completes. Pressing `Enter` during a tool call queues your message without interrupting the turn, so each hook keeps its usual `timeout`. Pressing `Esc` cancels the hooks at once. When the hooks have to run, send your message with `Enter` or `Ctrl+Enter` and leave `Esc` alone.